**Q: One agent versus many for coding: what's the difference, according to Anthropic?**

Anthropic's 2026 Agentic Coding Trends Report compares the two point by point. A single-agent workflow processes tasks sequentially through one context window, which creates sequential bottlenecks, while multi-agent teams offer parallel processing. One agent has a single perspective with blind spots, and a team brings diverse views that catch issues. The context window limits a single agent's scope, whereas a team has distributed context capacity. A lone agent applies general-purpose reasoning, and team members have role-specific specialties. Finally, the report associates single agents with minutes-to-hours tasks and multi-agent teams with days-to-weeks projects.